**Why agentic coding changed planning on the Claude Code team**

Fiona Fung, Director of Engineering for Claude Code and Claude Cowork, spoke at Code w/ Claude SF 2026 about how her team's processes and structure changed once agentic coding, in which Claude does the work of typing the code, became the default way of working.

Her argument started from cost. For years, she said, engineering bandwidth was the expensive part of building applications, and the processes for planning and shipping software, first waterfall and then agile, were designed around that expense. On the Claude Code team, writing code, writing tests and refactoring rarely slowed things down anymore. Bottlenecks still existed, but verification, code review and security now occupied that place.

A process, in Fung's account, is introduced to close a gap or make something work better, and it rarely disappears on its own once the gap has gone. Many of the team's existing processes stopped working under agentic coding, so the team rewrote its norms in four areas: planning, context gathering, code review and team makeup.

Planning shows the pattern clearly. The old norm was to spend much more time pre-planning because coding time was expensive. When Fung first joined, the team wrote what she called "a pretty good six month roadmap," and so many things changed because of Claude Code that it was out of date by month three.

Its replacement is what she calls just-in-time (JIT) planning, which she likens to JIT compiling: doing just the right amount at the right time. Design docs gave way to discussions in pull requests (PRs) or prototypes, and product reviews became few because the space moves fast. The process became to build a prototype, get a lot of internal users on it, and start acting on their feedback.